**Is revoking a mystery CA enough?**

Not always. If a Claude Enterprise MCP tunnel's page lists a certificate authority (CA) that no one in the organization can explain, start by checking whether it is an old CA that an install continues to serve. A CA with no explanation after that check calls for the response to a compromised MCP tunnel, and an Owner having revoked the CA doesn't remove that requirement. The old-CA check opens the procedure named "Revoke an unused certificate", which you carry out together with an Owner.